**Launch checklist ordering: we're adding scheduled deployments in Claude Managed Agents. Turn on the schedule first, or subscribe the webhook endpoint to the run events first?**

Subscribe first. An event reaches only the endpoints that are subscribed to its type at the moment it is emitted. If your first scheduled run fires `deployment_run.started` or `deployment_run.failed` while nothing is subscribed to those types, those events are never delivered, and adding the subscription afterwards doesn't backfill them.

Subscriptions are chosen per `data.type`, the event type field in the webhook payload, under Manage -> Webhooks in the Console. Add every type you expect to handle before the feature that produces it goes live.